**Q: My understanding is that cache reads generally don't eat into our organization's input-token rate limit on the Claude API. Correct?**

That is usually correct on current Claude models. Rate limiters in the Claude API have a type, and on current models the organization's input-token limit usually has the type `input_tokens_per_minute_cache_aware`, which does not count cache reads. Anthropic's API reference says "usually", so this is the common case and not a guarantee for every limit.

The other input-token type, `input_tokens_per_minute`, counts every input token, cache reads included. A workspace limit of that type applies alongside the organization's limit, so cache reads do count toward that workspace limit even when the organization's limit leaves them out.